**I assumed a company with Cresta's engineering depth would write the whole agent stack for Conductor itself. Isn't that what happened?**

It isn't. Under the advice "Focus on your unique advantages," the Cresta team describes drawing a hard line while building Conductor, its natural language agent builder. On one side sat the expertise only Cresta could bring: its conversation data and its understanding of customer experience. On the other sat whatever it could take off the shelf from the Claude Agent SDK, which runs beneath Conductor as a general-purpose harness for gathering context, calling tools, and writing and running code. Cresta refused to build anything that fell on the wrong side of that line.